**Re-rendered `system` prompts and growing `tools` lists**

A re-rendered `system` prompt invalidates preserved thinking on Claude models such as Claude Mythos 5.2 and Sonnet 5.5, and so does a `tools` list that gains entries when a plugin connects. Preserved thinking is the Claude API requirement that a replayed `thinking` block match the conversation recorded in its `signature`. That record includes the top-level system prompt and the tool set, so a request in which either has changed no longer agrees with what earlier blocks recorded.